# Decision guide: moving from Legacy ZDR to EFS with your own Cloud Storage bucket

Organizations with a Legacy Zero Data Retention (ZDR) arrangement have several routes to Enterprise Frontier Safeguards (EFS, in beta) with customer-owned storage, where Sealed Safety Data lives in a Google Cloud Storage bucket they own. All routes need a bucket that has passed its Console test or been activated by API.

**An existing workspace, through the Admin API.** Attaching the bucket to a workspace that is on Legacy ZDR moves that workspace to EFS. The request can fail with a `message` saying the workspace can't move to your own storage. In that case, switch to the next route.

**A new workspace, through the Admin API.** Put the `inference_data_privacy` settings used for an attach into a Create Workspace request. The Java and PHP name is `inferenceDataPrivacy`, and C# and Go use `InferenceDataPrivacy`. The workspace starts with the bucket attached and uses EFS even when the organization has Legacy ZDR. A `workspace_created_incomplete` result means the workspace already exists, so don't resend the request.

**The Claude Console on Claude Models on Google Cloud (Anthropic managed).** With Legacy ZDR on this platform, use a new workspace. Select the **Enterprise Frontier Safeguards** card and the bucket during creation. Speak with your Anthropic account team beforehand, because Sealed Safety Data might go to Anthropic-managed storage at first.

Whichever route you take, confirm the organization first. Creating or saving a workspace with the bucket selected, or a first successful attach, makes the storage destination impossible to delete and stops any other Anthropic organization from using the bucket for customer-owned storage.